Supermetrics reported several changes across customers using its Claude connector for marketing data. Daily pacing checks arrived in Slack in place of a monthly scramble, and anomaly alerts caught click-through drops before a client asked. Teams that had optimized weekly began optimizing daily, which freed time for strategy and creative work. The company also reported that solo marketers and small teams, who never had a data specialist to turn to, got the same capabilities as everyone else.